To see typos flagged as you write a prompt in Claude Code, install one of three spell checkers first: aspell, hunspell or ispell. Claude Code uses the installed checker to underline misspelled words, and it looks at nothing beyond the input box. The feature stays off until you configure it, because its setting has no value by default. Switch it on through the `spellcheck` object in user or managed settings, for example `"spellcheck": { "enabled": true, "language": "en_GB" }`, which also selects the `en_GB` dictionary.